A product manager asks whether the team's planned Zoom assistant can stay out of the attendee list and still post a thumbs-up when someone finishes speaking. According to the comparison in the Zoom plugin in Anthropic's knowledge-work-plugins repository, neither of the two bot types it compares does both. An RTMS (Real-Time Media Streams) bot is an invisible, read-only service. It does not appear in the participant list, it cannot interact, and it has no recording control. A Meeting SDK bot is a visible participant that can send chat and reactions, and it has full recording control, covering local, cloud and raw recording. The product manager has to decide which matters more. Staying unseen points to RTMS with no reactions, while posting the thumbs-up requires a Meeting SDK bot that attendees will see.